An application may want Claude to pick up a tool partway through a conversation and call it at once. Claude's tool search feature allows this because a tool result can carry tool definitions: the answer to a search delivers the newly found tools. In the Python code of the Claude Cookbook recipe "Tool search with embeddings" (November 24, 2025), this relies on the beta header `anthropic-beta: advanced-tool-use-2025-11-20`. The recipe's name for the mechanism is dynamic tool loading.